**Q: We have a custom tool called `ant__lookup`. Will it keep working when we move self-hosted Claude Managed Agents from 0.17.0 to 0.20.0?**

It won't. Releases after 0.17.0 disallow custom tool names that begin with `ant__`, and an agent that still has such a tool is unable to start sessions.

The fix has three parts. Create a new agent version in which the tool has a name without that prefix. Then point your coordinators (agents that work with subagents) and your clients to that new version. Finally, make your clients accept both the old name and the new one until your existing sessions have ended.